Transcripts and bulleted lists are cases where a developer may want to decide the citable units personally instead of accepting automatic sentence splitting. With citations on the Claude API, sentence chunking is the default for PDF and plain text documents. When that default offers too little control over how finely Claude cites, send the material as a custom content document.